Content gets flagged if it states a material fact untruthfully or leaves out a material fact needed to keep a statement from misleading. It is also flagged when the adviser lacks a reasonable basis to believe that a material statement of fact could be substantiated upon SEC demand, or when information would reasonably be likely to lead to an untrue or misleading implication or inference about a material fact. In the SEC compliance checklist of Anthropic's Claude for Financial Advisors plugin, a July 2026 snapshot, these are items one to three of the seven general prohibitions of Rule 206(4)-1(a).